**Q: I created a version of our organization's plugin and spotted a mistake. Can I edit or delete that version with the Anthropic Python SDK?**

Not through the versions resource: the Anthropic Python SDK has no update or delete method for plugin versions. The beta resource `client.beta.organization.plugins.versions` does let you add a version and see the existing ones. Calling `versions.create(plugin_id, **params)` sends a POST and returns a `BetaPluginVersion`, while `versions.list(plugin_id, **params)` sends a GET and returns `SyncPageCursor[BetaPluginVersion]`. Both go to /v1/organizations/plugins/{plugin_id}/versions and take the plugin's ID first. The resource's remaining methods are `retrieve` and `download`, both GET requests.

```python
versions = client.beta.organization.plugins.versions
new_version = versions.create(plugin_id, **params)
all_versions = versions.list(plugin_id)
```